**Q: I've used AI tools for a while and already fact-check answers. Is "Discernment" in Claude Academy's AI Fluency for Small Businesses course just another word for that?**

It covers more ground than fact-checking. In AI Fluency for Small Businesses, Discernment means judging what the AI returned and then feeding that judgment forward. The critical evaluation looks at three aspects of the output: its quality, its relevance and its bias. It also looks at the collaboration itself, meaning how the exchange between you and the model is going.

The forward-feeding part is what a plain fact-check tends to miss. The purpose of the evaluation is a sharper next prompt, so an answer that is accurate but irrelevant to your business still tells you something to change in your request.